The founder of a two-person software studio is designing an agent that builds small applications for customers. He wonders whether hosting the model on Google's cloud would make it easier to link the agent to the other services there.

One customer quoted on Anthropic's Claude on Google Cloud page describes that benefit. Amjad Masad, a Founder and CEO, said: "Our AI agent is made more powerful through Anthropic's Claude models running on Vertex AI." Vertex AI is Google Cloud's platform on which his company runs the models. According to Masad, the integration lets his company easily connect with other Google Cloud services, like Cloud Run, which work together behind the scenes to help customers turn their ideas into apps. His statement reports one company's experience, and Cloud Run is the service he names as an example.